Organizations that want to handle authentication, usage tracking, budgets and audit logging for Claude Code in a single spot they control, without handing provider credentials to each developer, can put a proxy between Claude Code and the model provider. Developers then prove who they are to that proxy and never hold the provider's credentials themselves. The organization runs this proxy itself, and it is called a gateway.